**Q: I heard the Claude Code desktop app got a big update in February 2026. What was in it?**

On February 20, 2026, Anthropic announced a set of improvements to Claude Code on desktop. They let users preview running apps, have code reviewed automatically, have pull requests (PRs) fixed and merged automatically, and switch between desktop, mobile and the command-line interface (CLI). Anthropic described the aim as closing the development loop, so that a developer can go from writing code to merging PRs in one place. The company said that together the updates help users "spend less time on the toil around code and more time on the parts you enjoy."